`Paginate()` is the right pick in the Anthropic C# SDK when code wants each result of a paginated Claude API list and has no interest in page boundaries. It hands back an `IAsyncEnumerable`, consumed with `await foreach`, and automatically fetches additional pages as they are needed. The example lists message batches, with `parameters` holding the list request's parameters:

```csharp
using System;

var page = await client.Messages.Batches.List(parameters);
await foreach (var item in page.Paginate())
{
    Console.WriteLine(item);
}
```